**Bonsai in the Claude Marketplace**

Bonsai is listed as a plugin in the Claude marketplace, at claude.com/marketplace/plugins/bonsai. Its tagline names both the scope and the audience: "CRM, proposals, contracts, time tracking and invoices for freelancers and consultants."

CRM stands for customer relationship management, meaning software that keeps records of clients and dealings with them. Bonsai describes itself as an all-in-one CRM and business tool for freelancers, solopreneurs and consultants. By its own account, it puts clients, proposals, projects, time and invoices in one place, so that a separate app isn't needed for each.

Once Bonsai is connected to Claude, a user can run client work by asking in ordinary language. Bonsai says this covers the whole span "from first lead to final invoice," and its listing pitches the benefit as less admin and more time for paid work.

The plugin has six key feature areas, and Bonsai gives a sample request for each:

1. **CRM:** "Add Alex Rivera at Acme as a contact."
2. **Deals:** "Add a $12,000 deal for Acme."
3. **Proposals and contracts:** "Draft a web design proposal for Acme."
4. **Projects:** "Start a $5,000 website project for Acme."
5. **Time tracking:** "Log 2 hours on the Acme project."
6. **Invoices:** "Invoice Acme for 10 hours at $150."

Each sample is a single sentence about the same example client, Acme, and the six run from recording a person to billing for hours.